**Q: Our channel has no guests, isn't shared with any outside company, and only shows up in one workspace. The bundle is attached right to it, but Claude Tag won't use the federated connection. We're on Enterprise Grid with the guest setting at Channel only.**

Look at where the channel was created. A channel created at the Enterprise Grid organization level counts as shared across workspaces, even if it appears in only one.

In a channel shared across workspaces in your Enterprise Grid but not with another company, Claude can't use federated connections when **How should Claude work in channels with guests** is set to **Channel only**. This holds with or without a guest in the channel, and attaching the bundle directly to the channel doesn't change it.